**Q: After a reorg we have a pile of stale Claude Enterprise groups. I want to review their membership, then drop the empty ones. What goes on the key?**

Put both group scopes on the Enterprise Admin API key. `read:rbac_groups` handles the review, since it reads groups and the members in each. `write:rbac_groups` handles the cleanup: it deletes groups, and it can also create and rename them and add or remove group members. The write scope doesn't cover read endpoints, which is why you need the pair.

These scopes in Admin API user management are separate from the member scopes. `read:members` and `write:members` deal with members, roles, and invites, so a key holding only those two isn't set up for group management.